Three things can end a deferred tool's invisibility to preserved thinking on the Claude API: a tool result, a tool-search result, or a `tool_addition` that names it. Before any of them does, a difference in that tool between requests leaves replayed `thinking` blocks unaffected on models such as Claude Fable 5.1. Afterwards, the tool is compared like the others, so a difference counts as an edit. The tools that receive this temporary treatment are `defer_loading` tools.